Just before committing her first draft of a board-game rules assistant, a Java developer spots a string constant holding her Anthropic API key. She had pasted it in to get things running, and now she is considering a small class that reads the key from a text file on her machine.

Neither the constant nor the class is needed. The Anthropic Java SDK, used here for Claude Managed Agents, finds credentials by itself:

```java
import com.anthropic.client.okhttp.AnthropicOkHttpClient;

var client = AnthropicOkHttpClient.fromEnv();
```

`AnthropicOkHttpClient.fromEnv()` resolves credentials from the `ANTHROPIC_API_KEY` variable, the `ANTHROPIC_AUTH_TOKEN` variable, or a profile created with `ant auth login`. This is the default way to build the client and the preferred one for local development. She deletes the constant, sets `ANTHROPIC_API_KEY` in her shell or logs in with the `ant` CLI, and the same line of Java works in either case.